**Q: We haven't hooked up a calendar. I assume that means the Common Room plugin's weekly briefing is off the table for us?**

It isn't, because the command has a fallback for that case. The weekly-brief command in the partner-built Common Room plugin, found in Anthropic's knowledge-work-plugins repository, normally gets meetings from the calendar connector, which the command file writes as `~~calendar`. Its second step handles a missing connector:

```
2. If no ~~calendar connector is available, ask the user to list their external calls (company name, date, attendees).
```

Claude is told to ask you for three details about each external call: the company name, the date and the attendees. The remaining steps, account and contact research for each meeting and then one compiled briefing, work from the calls you list.